`managed-agents-2026-04-01` is the beta header required to use vaults in Claude Managed Agents. Beta headers give access to experimental features and new model capabilities before they become part of the standard API. Vaults, which let you register an end user's third-party credentials once and reference them by ID at session creation, are in beta on every model.